**Comparing domain entries locally before calling the Claude Tag API**

A sync tool that checks for duplicates before it adds a domain entry to a Bundle should ignore list order, because the Claude Tag API (beta, Claude Enterprise only) does. An entry listing the same values in a different sequence still counts as a copy if its `action` (C#, Go: `Action`) and `match` (C#, Go: `Match`; Rust: `request_match`) equal those of an existing entry. The request then fails with status `409` and `domain_already_exists`.